Project tagging appears in the Claude changelog as a beta feature in which users tag their Claude projects with their charge codes or client-matter numbers. Once projects carry those tags, users can see most project spend grouped by tag. A separate changelog entry describes Project tags as generally available for eligible Claude Enterprise organizations.